**We run two apps under one company. I planned to join accounts on `sub`, since the same Claude user should have the same ID in both. Any catch?**

That join won't work. For signing in with Claude (beta), the ID token's `sub` claim is pairwise, meaning each OAuth app sees its own identifier for a given Claude account. Your two apps get different values for the same person, just as unrelated apps would. The discovery document lists both `public` and `pairwise` subject types, but your app always receives the pairwise kind.

Inside a single app, `sub` is stable, including across refreshes. Handle it as an opaque string: allow up to 255 ASCII characters, compare it case-sensitively, and don't parse it for meaning.